Lena has just cloned the anthropic-cli repository. Her task is to produce the program that hands Claude Managed Agents (CMA) sessions to sandbox pods on Kubernetes, and to confirm that its tests pass before a teammate packages it. She is unsure which directory to start from.

That program is `cma-dispatcher`, written in Go, and it is built from the `sandboxes` directory:

```sh
cd sandboxes
go build -o bin/cma-dispatcher ./dispatcher/cmd/cma-dispatcher
go test ./...
```

The build command compiles the package at `./dispatcher/cmd/cma-dispatcher` and writes the binary to `bin/cma-dispatcher`, both relative to `sandboxes`. The last line runs the tests from that same directory. For a quick check of the result, `bin/cma-dispatcher -version` prints the version without needing an environment key or a cluster.